A yoga studio's class-description tool is getting a Ruby rewrite, and the developer has a sticky note from a teammate who works in Python: "access key and secret key options, then region." Before typing them in, it pays to check one spelling.

In Ruby, the beta client for Claude Platform on AWS is `Anthropic::AWSClient`, and installing it takes two gems:

```bash
gem install anthropic aws-sdk-core
```

To sign requests with AWS Signature Version 4 (SigV4) using an explicit key pair, the tool passes `aws_access_key` together with the secret. Ruby names that second option `aws_secret_access_key`, whereas the Python client calls it `aws_secret_key`. The teammate's note therefore needs that one correction before it fits `Anthropic::AWSClient`. The region goes in `aws_region` or in the `AWS_REGION` environment variable.